Between $1.05 and $5.39 USD per attempt lies the price range of one model's `low` and `high` effort runs on Anthropic's internal agentic-coding benchmark, and the matching scores are 88.9% and 93.5%. At the level in between, `medium`, Claude Opus 5.5 at its own default was cheaper, costing under two thirds as much per attempt. Every level was a single pass over the 370 repository tasks with no advisor. The model in question is Claude Fable 5.2.